In the Compliance API, Delete project removes a project in claude.ai's new projects experience along with its remote sessions, attachments, and the memory Claude keeps for it, yet it is not a complete sweep. Six kinds of content can survive the call: some remote sessions, sessions from before an upgrade from a classic project, some scheduled tasks, published artifacts and local files, files that users uploaded, and some chats. The endpoint is open only to Claude Enterprise organizations and needs the `delete:compliance_user_data` scope on a Compliance Access Key.